A parking-payments app is launching a new security event collector and wants it to begin with the full history of sign-offs from its Claude organization. The developer also wonders what date range to use if the nightly job skips a few nights.

Both cases depend on the recorded start time of the last completed daily re-read of Security posture activities in the Compliance API Activity Feed. When no start is recorded, as on a first run, set `created_at.gte` as far back as needed. The feed keeps activities for 6 years, though it holds only changes made since it began recording these activities for the organization.

When more than a day has passed since the latest recorded start, set `created_at.gte` to 15 days before that start, not 15 days before now. A latest start of November 20 and a restart on November 24 give a `created_at.gte` on November 5.